**Q: Hi! I went hunting for agent methods in the Anthropic TypeScript SDK and I'm not sure where to look. Where do I create an agent, fetch it, change it and see all of them?**

Agents are managed under the beta namespace, at `client.beta.agents`:

```ts
client.beta.agents.create({ ...params })            // POST /v1/agents
client.beta.agents.retrieve(agentID, { ...params }) // GET /v1/agents/{agent_id}
client.beta.agents.update(agentID, { ...params })   // POST /v1/agents/{agent_id}
client.beta.agents.list({ ...params })              // GET /v1/agents
```

The first three methods each return a `BetaManagedAgentsAgent`, the type for a single agent. Both `retrieve` and `update` take the agent's ID as their first argument, and an update is sent as a POST to the agent's own path. Listing has a different return type: `list` gives you a `BetaManagedAgentsAgentsPageCursor`.